**Is there a way to get Claude to look at a video file, like a screen recording of a bug?**

Yes, the Claude marketplace lists a plugin called LetMeWatch for this purpose. Its listing describes it with the line "Give Claude eyes for video." According to that listing, LetMeWatch pulls key frames out of a video by means of scene detection and lets Claude analyze the content. The uses it names are screen recordings, bug reports, tutorials and any video content, so a recording of a bug is one of the cases it is meant to cover.

**I just came across the LetMeWatch plugin for Claude and noticed it has a skill inside it. I assumed the skill was only for recorded bug reports. Is that right?**

No, its scope is wider than that. The skill included in the LetMeWatch plugin is named `letmewatch`, and its job is to analyze video files by extracting key frames with scene detection. Its description tells Claude when to reach for it: "Use when the user wants you to watch, review, or analyze a video file (screen recordings, bug reports, tutorials, demos)." Bug reports are one of four examples in that description, alongside screen recordings, tutorials and demos, and the stated trigger is a request to watch, review or analyze a video file.

**LetMeWatch slash commands: three of them, correct?**

Correct. The LetMeWatch plugin in the Claude marketplace comes with three slash commands, which its listing shows under "What's included":

```
/video
/video-dir
/video-last
```

They sit alongside the plugin's `letmewatch` skill, which handles video files by extracting key frames with scene detection. All three names begin with `/video`; the second adds `-dir` and the third adds `-last`. LetMeWatch as a whole is presented as a way for Claude to analyze screen recordings, bug reports, tutorials and other video content.